Samuel, a help desk technician at a law office, has just installed a client certificate on a partner's laptop. The desktop Claude app was already running and already pointed at the firm's proxy. He wants to know how to make the certificate take effect and how to confirm it works.

Claude Desktop on third-party (3P) presents the mutual TLS (mTLS) client certificate only after the gateway's address is applied, which is done with **Apply Changes** and **Save & Restart**. Since this app is already configured, Samuel quits and reopens it.

The certificate lives in two places, so there are two checks. **Test connection** in the configuration window checks the certificate in the operating system's store. To check the PEM files, he sends a message in the Claude tab and another in the Code tab, and confirms that Claude replies.